**Q: I just came across the Risotto plugin in the Claude marketplace, and I'm new to all this. What would I actually be able to do with it day to day?**

The Risotto plugin's Claude marketplace listing names four activities that you can do directly from your AI workflow. You can browse tickets, search your knowledge base, look up users, and run runbooks and automation tools. Each activity has matching tools in the plugin: list_tickets and get_ticket for tickets, search_knowledge for the knowledge base, find_users and get_user_profile for people, and execute_tool alongside runbook tools such as list_runbooks and get_runbook. The point, as the listing frames it, is that this work happens from within your AI workflow.